Half of a sports-club newsletter tool is a Python worker and half is a TypeScript web server, and both call `global.anthropic.claude-opus-4-6-v1` on Amazon Bedrock's `bedrock-runtime` endpoint. The developer writing the setup script wants install lines that won't pull in a release this model can't work with.

The latest Anthropic SDK defaults to API version `2026-10-21`. Claude models numbered 4.6 or lower don't support that version on Bedrock, and requests sending it can return a 400 error. The commands below install the last major version of each SDK from before `2026-10-21`.

For the Python worker:

```bash
pip install -U "anthropic[bedrock]<2"
```

For the TypeScript server:

```bash
npm install @anthropic-ai/bedrock-sdk@0
```

The `<2` bound keeps the Python package under version 2 even with the `-U` flag, and `@0` selects major version 0 of the TypeScript Bedrock package.